**So if an export is weeks old, the Claude for Manufacturing skills should say when it last refreshed and still give the figures?**

Yes, with the age attached. The plugin's shared file `absent-is-not-zero.md` shows the pattern with a made-up example:

> "The inspection export last refreshed on 14 August, nineteen days ago. Every quality figure below is as of that date. Worth checking whether that scheduled job is still running."

The report names the last refresh date and how many days ago that was, says that the figures drawn from the export are as of that date, and suggests checking whether the scheduled job that produces it is still running. The aim is that the reader knows exactly how much to trust the numbers.